**"The GitHub App preflight failed transiently" in Claude Code**

This sentence ends an error that Claude Code prints when you launch a cloud session from a local repository and two steps fail together. First, Claude Code couldn't build or upload the bundle of your repository. Second, the preflight, which checks whether the cloud service can clone the repository from GitHub, gave no definite answer. It ended in an error that a retry could clear, such as a network error, a timeout or a temporary server error.

```text
Could not upload repo bundle (<error>). The GitHub App preflight failed transiently (network or service hiccup) — retry in a moment to start from GitHub instead
```